An `rm -rf` aimed at positional parameters, or written inside a double-quoted `sh -c` script, is caught by Claude Code's dangerous-`rm` safety prompt from version 2.1.261. A second tightening in that version concerns links that pack content into the URL of a public diagram renderer. These count as uploads to the renderer's site and lose automatic approval unless the user requested them; this rule is part of auto mode.